Fakechat is a plugin for Claude Code that appears in the Claude plugin marketplace on claude.com. It provides a web chat that runs on localhost, meaning the chat is served from the user's own machine, and its interface follows the style of iMessage. The marketplace listing describes it as a "Localhost iMessage-style web chat for Claude Code."